The retry setting of the Anthropic SDK client deserves a higher value in a tool loop for async tools, the Claude Messages API feature that lets slow custom tool calls keep running while Claude works (Claude Opus 4.8 and newer). The default is 2 retries, and `max_retries=10` is the kind of value to use. At the default, a short API overload can end the loop within seconds. A loop whose `finally` block stops running work then also cancels jobs that were still in progress, such as a test run.